**Admin API rate limits for Claude Enterprise user management**

*Getting 429s from a script that reads members and groups in parallel. I thought each endpoint had its own quota. What are the real numbers, and do invites count?*

The quota is shared. Admin API endpoints draw on one limit of 100 requests per minute for each organization, so your member reads and group reads add up against the same allowance.

Invite creation is the exception: it has a separate limit of 1,200 requests per hour in place of the per-minute one. Going over either limit produces 429 Too Many Requests. For member lists, a larger page size cuts the number of calls, since `limit` defaults to 20 and goes up to 1,000.